People book remote guitar lessons through Lena's site on all kinds of browsers, and she wants to tell a student up front if sound, camera or screen sharing will not work. The Zoom Video SDK for Web has a static method for this check. As documented in the API reference of the Zoom plugin, a partner-built Claude plugin in Anthropic's knowledge-work-plugins repository, `ZoomVideo.checkSystemRequirements()` checks browser compatibility and returns a `MediaCompatibility` object. That object holds three booleans: `audio` for audio support, `video` for video support and `screen` for screen share support. Because each is reported separately, Lena can react to exactly the capability that is missing.

```typescript
const compat = ZoomVideo.checkSystemRequirements();
if (!compat.audio) console.log('Audio is not supported');
if (!compat.video) console.log('Video is not supported');
if (!compat.screen) console.log('Screen share is not supported');
```